# Design note: output cap for a Claude Opus 5.5 repository agent

**Decision.** Our agent loop on the Claude API runs Claude Opus 5.5 at its default effort, `medium`, with an output cap (the per-turn ceiling on generated tokens) of 64,000.

**Evidence.** All numbers come from Anthropic's internal measurement on about 130 repository tasks.

*Why not 16,384.* Opus 5.5 solved 57.6% of tasks there and 75.6% at 64,000. An attempt cost $3 USD under the lower cap and $4 USD under the higher one, at list prices, so 18 points came for about a dollar. The lower cap looks harmless from turn statistics alone, since just 0.56% of Opus 5.5 turns passed 16,384 tokens when the cap was 128,000. The solve rates say otherwise.

*Why 64,000 is enough.* In the 128,000-token run, the longest Opus 5.5 turn was about 61,000 tokens, so none crossed 64,000. That run scored 68.9%, below the 64,000 run, but we draw no conclusion from the gap. Each was one run, and the cap cut off no attempt in either.

**If we change models.** The figures differ for the Fable models, so a switch reopens this decision.

| Measure | Claude Fable 5.1 | Claude Fable 5.2 |
| --- | --- | --- |
| Turns over 16,384 tokens (128,000 cap) | 0.46% | 1.7% (303 of 17,750) |
| Turns over 64,000 tokens (128,000 cap) | 2 of 14,331 | 7 of 17,750 |
| Cost per attempt, 16,384 cap | $8 USD | $6 USD |
| Cost per attempt, 64,000 cap | $13 USD | $19 USD |

Fable 5.1 costs are as a customer is billed, and Fable 5.2 costs are at list prices.